**Concurrent Orchestration: Many Agents, One Task**

Anthropic's guide "Building Effective AI Agents" includes, among its agentic workflow patterns, the parallel workflow, also called concurrent orchestration. In this pattern several agents run simultaneously on the same task, and each contributes an independent analysis from its own perspective or specialization. The guide likens the arrangement to the fan-out/fan-in cloud design pattern, and notes that results are often aggregated but are not required to be.

Two benefits follow from working in parallel instead of in sequence, according to the guide. Overall runtime drops, and the problem space receives comprehensive coverage. Each agent can also produce results within the workload on its own, for example by invoking tools or by updating different data stores.

Independence is the defining structural trait. The agents do not hand off results to one another. An individual agent might still invoke additional agents, using an orchestration approach of its own. Designers also have a choice about which agents take part, because the pattern supports deterministic calls to all registered agents as well as dynamic selection of agents based on what the task requires.

The guide recommends parallelization in two situations. The first concerns speed: a task has been divided into subtasks that can be processed at the same time. The second concerns confidence: several perspectives are needed to reach a higher-confidence result. Behind the recommendation is a general claim that the guide makes about AI models, without singling out any one model. For complex tasks with multiple considerations, it says, models generally perform better when each consideration is handled by a separate call, since this allows focused attention on each specific aspect.